Ben, a junior developer, is about to open his first pull request at a new job and does not know which kind of review to ask for. With the PR Review Toolkit plugin from the Claude plugin marketplace, he does not have to pick just one. The plugin's six agents activate based on the user's requests, and one prompt can cover all of them:

```
Review my code before I create this PR
```

A request like that starts a comprehensive quality check across every review dimension: comment accuracy, test coverage, error handling, type design, code guidelines and simplification. Narrower prompts trigger individual agents instead; asking whether tests cover edge cases, for example, brings in PR Test Analyzer.